"How much is there to wrap?" a product manager asks while estimating a sprint. Her team plans to add Zoom's health-related calls to an internal client library, and she wants the size of the job before she commits to a date.

The Zoom plugin for Claude, a partner-built plugin in Anthropic's knowledge-work-plugins repository, gives the count in its rest-api reference for the Zoom Healthcare API. The inventory shows 3 endpoint operations, 2 path templates and 1 tag. A path template is a URL pattern that may contain a placeholder, and these are the two:

```
/clinical_notes/notes
/clinical_notes/notes/{noteId}
```

Operations outnumber paths because `/clinical_notes/notes/{noteId}` serves both GET and PATCH, while `/clinical_notes/notes` serves one GET. All three operations are grouped under the single tag `clinicalnotes`. She can therefore scope the work as three calls, each of them dealing with clinical notes.